Claude Haiku 5.5 has a 1M-token context window and 128K max output, against 200K and 64K on Claude Haiku 4.5. Its pricing starts from $0.10 input and $0.50 output per million tokens, where Claude Haiku 4.5 charges $1 and $5. Thinking is adaptive with a default effort of `medium`, in place of the manual extended thinking of the older model. The reliable knowledge cutoff is Jun 2026 for Claude Haiku 5.5 and Feb 2025 for Claude Haiku 4.5.